`example_search_users` is the search tool in the complete example server of Anthropic's mcp-builder Python guide (`anthropics/skills`). It is registered with FastMCP's `@mcp.tool` decorator, which receives a name and an `annotations` dictionary holding a title and four hints. The function is asynchronous, accepts a single `params` argument typed as the Pydantic model `UserSearchInput`, and returns a string.

```python
@mcp.tool(
    name="example_search_users",
    annotations={
        "title": "Search Example Users",
        "readOnlyHint": True,
        "destructiveHint": False,
        "idempotentHint": True,
        "openWorldHint": True
    }
)
async def example_search_users(params: UserSearchInput) -> str:
```